**A nightly test whose login runs out within a month**

Marcus runs QA automation at an accounting software firm. He signed in to Claude Code on the team's permanent CI machine, watched the nightly runner-image test pass for weeks with no attention, and assumed the sign-in renews itself indefinitely.

Only part of it renews. The Claude Code CLI automatically refreshes the short-lived claude.ai access token that `claude -p ... --environment` and `claude -p ... --cloud` use. The refresh-token grant underneath it is capped at 30 days, counted from the initial login.

To keep testing his self-hosted environment (cloud sessions on the team's own runner image, in public beta on Team and Enterprise plans), Marcus has to sign in again on that long-lived host. He runs the command interactively, and he does it before the login's earliest end date:

```bash
claude auth login
```